**Q: If we connect our drive to Claude Enterprise, won't people be able to ask Claude for files they aren't allowed to open?**

No. When Claude uses a connector, it inherits that member's own permissions from the connected service. A file, channel or record that the member can't access in the original system stays out of reach through the connector as well, because the permission boundary carries through. So if one colleague can open a drive file and another can't, Claude can fetch it for the first and not for the second. Enabling the connector lets Claude work within what each member can already reach in that application.